A newly hired employment attorney at a software company has just installed a plugin and wonders how it will learn where the staff are located and when a matter should go up the chain.

For the Employment Counsel Plugin (`employment-legal`) from Anthropic's anthropics/claude-for-legal repository, the first run answers this:

```
/employment-legal:cold-start-interview
```

The interview asks which states and countries the company has employees in. It reads the handbook and three recent termination memos, so the attorney should have those documents ready. From this material it builds a jurisdiction-aware escalation table, which sets out escalation rules that take location into account.

The resulting configuration is stored at `~/.claude/plugins/config/claude-for-legal/employment-legal/CLAUDE.md`. That file survives plugin updates, so installing a newer version does not erase the attorney's setup.